The PDF.net plugin for Claude, which connects directly to a user's pdf.net library, includes ten library and file tools:

- `list_document_tree`
- `find_in_documents`
- `create_folder`
- `move_resource`
- `rename_resource`
- `delete_resource`
- `import_file_from_url`
- `download_pdf_document`
- `open_pdf_document_manager`
- `get_profile`

They make up half of the 20 tools named in the plugin's Claude marketplace listing, which says that the plugin organizes the library into folders.